**Closing Slack while Claude is busy**

You don't have to leave Slack open for Claude to finish something you handed it. Say you ask Claude to pull the open items on a launch checklist and then close Slack: the job carries on without you, and the answer goes to the same thread. The reason is that tasks given to Claude Tag execute in the cloud.